Picture an agent that calls the Claude API twenty times with the same long set of instructions at the start of each request. Processing those instructions anew on each call adds to time to first token (TTFT), the delay before any output begins. If the instructions sit in a cached prefix, each call that finds them in the cache skips that reprocessing and starts producing output sooner. The mechanism behind this is the prompt cache read, and its benefit applies on every call that performs one.